An agent that needs a different `tool_choice` for its final step can't set it on a continue request of a Claude API message thread (beta), because a changed fixed field returns a 400 error. An updated `system` or `tools` value is refused there too. The way forward is to take the application's own copy of the full conversation, attach the new values, and start a fresh thread with `"thread": {"type": "create"}`. When `system` or `tools` change on a model with preserved thinking, leave the existing `thinking` and `redacted_thinking` blocks out.